**Do I send the marketplace zip to validate_archive in a JSON body, like most API calls?**

Not for this endpoint. Validate Plugin Marketplace Archive (`POST /v1/organizations/plugin_marketplaces/validate_archive`, Plugins API, Claude Enterprise organizations only) takes `multipart/form-data`, with the `.zip` in a form field called `archive`. In curl that is:

```bash
-H 'Content-Type: multipart/form-data' \
-F 'archive=@/path/to/archive'
```

The part must be a file part that has a filename. Leaving the filename off, adding a second archive part, or including any other form field gets a 400. The zip has to be DEFLATE- or STORE-compressed and no larger than 32 MB, and a bigger one gets a 413. Its contents can sit at the root or inside one wrapping folder.